Yusuf is writing his first Claude Code plugin in a local folder. He wants to try each revision quickly, and he doesn't want a half-finished version to stick around in his later sessions.

The `--plugin-dir` flag loads a plugin for the current session only. He points it at his working directory:

```bash
claude --plugin-dir ./my-plugin
```

The path can be a directory or a `.zip` archive, and a folder of plugins loads several at once.

When a colleague sends him a zipped plugin to test next to his own, Yusuf repeats the flag, once for each path. Here `A` is a directory and `B.zip` is an archive:

```bash
claude --plugin-dir A --plugin-dir B.zip
```

Because the loading lasts for one session, he adds the flag again each time he wants these plugins.